**Clearing pending approvals when the status turns `running`: safe?**

*My UI empties its list of waiting calls as soon as a thread leaves `requires_action`. Claude Managed Agents, async tools.*

That can drop calls that still need you. With async tools (beta, header `managed-agents-2026-04-01`), answering the last waiting call moves a thread to `running`, but other input can do it sooner. One answer can do it while other calls still wait. So can an accepted message, a message from inside the session (such as a subagent's reply), or an update that removes a waiting call's tool.

The thread can then go idle again with no response from the agent. If it returns to `requires_action`, `stop_reason.event_ids` names every call that waits on you at that moment, which gives your UI a current list.